**Q: My agent on the Claude API makes a long string of model calls per task. Each is fast enough, but the total is painful. How do I cut it?**

Four levers address a loop with many model calls. Prefetch what the application already knows, so Claude doesn't have to ask for it. Return more per call, for example bigger pages of results. Move steps from the model into ordinary code. Or use programmatic tool calling.

Two of these carry a catch. A prefetch can delay the first visible output, which matters if someone is watching the response arrive. Bigger pages add input tokens. Measure time per completed task, beside the current setup, to see whether the trade pays on your workload.